Adopting Claude API user profiles after you already have many end customers means creating one user profile for each of them. Your organization has no cap on how many it can hold, but the create calls are rate limited. Reach out to your Anthropic account team ahead of the bulk registration, since they are able to raise the limit for it. A call that exceeds the limit fails with a `429` error that includes a `retry-after` header.